**Effort sweeps are model-specific**

An effort sweep is a run of your evals at each effort level (`low`, `medium`, `high`, `xhigh`, `max`) to find the best balance of intelligence, latency, and cost. Its result belongs to the model it was run on. The level names are shared between models, but the amount of thinking behind a given name is not the same. A sweep completed on Claude Fable 5 should therefore be run again on Claude Fable 5.1 before a level is chosen.